# A pairing session on Anthropic Go SDK traces

Two developers are adding OpenTelemetry tracing to a Go service that calls Claude through the Anthropic SDK.

**Dara:** I want the Claude call to show up under our own span, the record we keep for the summarize step.

**Milo:** Then make the call from inside that span. Start it, defer its end, and give the SDK the context that comes back.

```go
ctx, span := otel.Tracer("my-service").Start(ctx, "summarize_issues")
defer span.End()

message, err := client.Messages.New(ctx, params, option.WithOpenTelemetryConversationID("conv_42"))
```

**Dara:** What shape does the trace take?

**Milo:** Three levels. Our `summarize_issues` span contains the SDK span, and the SDK span contains the Claude API span.

**Dara:** And the last argument on that call?

**Milo:** A request option. `option.WithOpenTelemetryConversationID` goes after the params and attaches the conversation ID `conv_42` to that one call.

**Dara:** How does `client` find the tracer provider?

**Milo:** There are two routes. We can run `otel.SetTracerProvider(provider)` and build an ordinary `anthropic.NewClient()`, or we can give the provider to a single client with `anthropic.NewClient(option.WithTracerProvider(provider))`.

**Dara:** Suppose the API span doesn't join the trace. Where do I look?

**Milo:** One cause is the propagator, the piece that carries trace context in headers. OpenTelemetry for Go registers none by default. Until we register one, the SDK sends no `traceparent` header and API spans cannot join. This line fixes that case:

```go
otel.SetTextMapPropagator(propagation.TraceContext{})
```